Section 7.2, Participant Discontinuation/Withdrawal from the Study, in the NIH/FDA clinical trial protocol template of Anthropic's clinical-trial-protocol skill, asks the author to provide a list of reasons participation may be discontinued. It notes that distinct discontinuation criteria for participants and for cohorts may be appropriate. In that case, both sets of criteria should be listed separately, and the distinction between the two must be stated clearly.